**System context and tool results cannot open a session**

Trying to start a session in the Claude Managed Agents beta with a `system.message`, or with a tool result of any kind, will not pass validation at creation. The events sent with CreateSession are restricted to two types: a `user.message`, or a `user.define_outcome` that states a goal and rubric. Since validation is all-or-nothing, one disallowed event affects the whole list. This restriction applies to the `initial_events` field.